The `mcp-client-2026-09-15` beta header for the MCP connector is available on two platforms: the Claude API and Claude Models on Google Cloud (Anthropic managed). It includes the earlier `mcp-client-2025-11-20` header and is sent in its place. Combined with the `inline-tools-2026-09-15` beta, it allows an `mcp_toolset` to be the definition of a tool added in a system message.